Two data scientists at a recipe site are arguing over a search prototype. They have turned each recipe into a list of numbers, and one insists on dividing by vector lengths before comparing, while the other simply multiplies matching entries and sums them. Both methods rank the recipes identically, and neither knows why.

Their vectors are Voyage AI embeddings, the kind that the Claude Cookbook's Retrieval Augmented Generation guide uses through the `voyageai` library for its basic retrieval system. A reference answer in that guide's evaluation set (published July 2, 2024) explains the tie: Voyage embedding vectors are normalized to length 1. Because of that normalization, dot product and cosine similarity are equivalent ways to calculate the similarity between two Voyage embeddings. Either colleague's method works, and the equivalence depends on the vectors having length 1, as Voyage's do.